**The limits of the `workspace:manage_tunnels` scope**

`workspace:manage_tunnels` is the scope that a federation rule needs for programmatic access when you set up an MCP tunnel on Claude Platform (research preview). It carries no access to the Messages API. When a Workload Identity Federation token is the credential for a message that calls a tunneled Model Context Protocol (MCP) server, it must have `workspace:inference` or `workspace:developer`, and it must be for the workspace in which the tunnel was created.